**Q: Does Claude's summary have to be in XML for me to pull out individual sections? My pipeline is all JSON.**

No. The Claude Cookbook's summarization guide uses XML tags in its guided sublease summary, but it states that JSON or any other format would also work. In the guide's Python example, which defaults to `claude-sonnet-5-5`, the prompt asks for each part of the summary in its own tag, such as `<parties involved>`, `<term and rent>` or `<consent and notices>`. Since every section is delimited that way, code can extract one section on its own, for instance to print just the parties. The guide's worked parser is a regular expression written for the XML version, so a JSON version would need its own prompt wording and parsing step.